A travel-planning assistant has two formatting problems. Its final itinerary must load into a mobile app as JSON, and its calls to a hotel-search tool sometimes carry badly formed arguments. The developer wonders whether one setting handles both.

On Claude Platform, structured outputs is the name for two separate features, and each matches one of these problems:

- **JSON outputs**, set through `output_config.format`, control the format of Claude's response. This feature fits the itinerary.
- **Strict tool use**, turned on with `strict: true` on a tool, guarantees schema validation on tool names and tool inputs. This feature fits the hotel search.

The developer therefore sends the itinerary schema in `output_config.format` with `type: "json_schema"` and marks the hotel-search tool with `strict: true`. The Claude API accepts the two features independently or together in one request.